In-house counsel send several kinds of letters before any litigation begins: payment demands, breach/cure notices, cease-and-desist letters, employment separation demands and preservation demands. Anthropic's claude-for-legal GitHub repository gives the work product for all of these one location. Within its Litigation Counsel plugin, whose directory name is `litigation-legal`, each such letter the counsel sends has its pre-litigation work stored under the folder named `demand-letters/`.